**Q: I found a "flattening guide" in the Bio-Research plugin. What does it cover?**

It explains how to turn ASM data into ordinary tables. The guide belongs to the instrument-data-to-allotrope skill, part of the Bio-Research plugin in Anthropic's knowledge-work-plugins GitHub repository, and its path is `bio-research/skills/instrument-data-to-allotrope/references/flattening_guide.md`. ASM is hierarchical JSON, with documents nested inside other documents. Flattening converts that JSON into a flat 2D table, written as CSV. The guide names three destinations for the result: import into a LIMS (laboratory information management system), analysis in a spreadsheet, and data engineering pipelines. It covers the row strategy, column naming, worked examples, data cubes and standard column sets per technique.